**Worked example: counting thinking tokens on Claude Opus 5.5**

Thinking blocks hold the reasoning that Claude produces before an answer. How the Claude API counts them depends on which request produced them. Take two requests to Claude Opus 5.5, a model that keeps thinking from earlier turns.

| Request | Input tokens | Output tokens |
| --- | --- | --- |
| First | 64 | 505, of which 163 were hidden thinking |
| Follow-up | 583 | Not needed here |

During the first request, the 163 thinking tokens were new. They counted toward `max_tokens`, occupied the context window and were billed as output.

In the follow-up, the same thinking arrived as history. The earlier input and output add up to 64 + 505 = 569 tokens, and the follow-up's input of 583 is 14 above that sum. The hidden thinking is in that input, because a kept block counts at the length of the full thinking even when its `thinking` text is empty. It no longer counts toward `max_tokens`, but it uses the window and is billed as input. Thinking from earlier requests of a turn still in progress, such as the steps of a tool loop, gets the same treatment.

On a model that strips earlier turns, such as Claude Haiku 4.5, the accounting differs. Stripped thinking is outside `max_tokens`, takes no room in the window and isn't billed.

As kept thinking accumulates, input plus `max_tokens` can become larger than the context window. The API still accepts such a request. If generation reaches the limit, it stops with a `stop_reason` of `model_context_window_exceeded`. Token counting gives the size of a conversation before it's sent.